Sports coaches upload match videos and crowded heat-map images to an analytics product, and its developer wants the most thorough visual reading Claude Fable 5.1 can give. So far she has been guessing which parts matter and cutting them out by hand before each request.

The setup that gives the full benefit on complex visual inputs hands that job to the model. Run Claude Fable 5.1 as an agent, give it access to a container, and put the raw images or videos inside that container. Install basic image-processing libraries there, such as PIL and OpenCV. The reason is that Claude Fable 5.1 works best on such inputs when it can iteratively analyze, crop, and visually verify what it sees. Where operating a container is too much overhead, an image-cropping tool alone also helps.